**How long a trial keeps following an adverse event**

Follow-up of a serious adverse event continues until it resolves or stabilizes. Adverse events in general can also be closed once judged unlikely to resolve, as with a chronic condition, and one still ongoing when the study ends is tracked until resolution or for at least 30 days after the last dose. Events come to light at every scheduled visit, through an investigator's question such as "Have you had any health problems since your last visit?", through what participants volunteer, and through immediate reports between visits. Anthropic's clinical-trial-protocol skill in anthropics/healthcare lays out this schedule.